Support agents open Hannah's ticket board in Claude every morning, and each time they click to move it beside the chat. She wants it to land there on its own.

Her MCP App's server can ask Claude to open the view (one rendered instance of the app's UI) in the side panel without a click. It sets `preferredDisplayMode` to `fullscreen` in `_meta.ui` of the view's `ui://` resource, on the content item in the `resources/read` result:

```json
{
  "uri": "ui://example/home",
  "mimeType": "text/html;profile=mcp-app",
  "text": "<!DOCTYPE html>...",
  "_meta": { "ui": { "preferredDisplayMode": "fullscreen" } }
}
```

With the MCP Apps SDK, she returns this item in `contents` from the read callback that she passes to `registerAppResource()`. The field is an extension outside the MCP Apps specification, and the place where it is declared can change. The side panel isn't available in every organization or conversation.